**Fixed plans and changing conditions: why data agility matters to the IRC**

Anthropic asked Kristy Crabtree, Global Lead of Technology for Programs at the International Rescue Committee (IRC), why data agility is so crucial in humanitarian work. Her answer set the way programs are funded against the way needs change on the ground.

| | The funded plan | Conditions on the ground |
|---|---|---|
| Timing | Funding takes a lot of advance planning | A flood or drought can arrive that no one could have planned for |
| Crabtree's example | A proposal for a mobile outreach program | A community-based service model turns out to be more effective |
| Consequence | The mobile outreach program is carried out even if things change | Pivoting can be difficult |

Crabtree added that everybody wants the humanitarian industry to do more with less. With funding tight everywhere, she called the ability to be more flexible and more responsive to what a community needs "huge." Data, she said, allows the IRC to make that decision instead of going on a gut feeling.

The IRC's pilot in Burkina Faso, which used Claude to build offline dashboards for health facility data, gave her a case of data informing a team's judgment. One dashboard surfaced a spike. The health team saw it quickly and spoke with frontline workers, who had already changed how they talk with youth in health facilities about prevention of and response to sexually transmitted infections (STIs). The team did not have to treat the spike as an alarm. It was able to confirm that the modified outreach approach was working and that more young people were coming in to seek services.